**One feed for consumption, another for failures**

A monitoring page for a Claude Managed Agents session often has a panel for what the session has consumed and a panel for what went wrong. The two are filled from different events. The running totals, meaning cumulative usage and tracked list cost, come as snapshots in `session.usage` events. The notice that an error occurred during processing comes under its own type, `session.error`.